An injected agent that is allowed to propose network rules can request every rule its ceiling (the maximum access for its kind) permits and receive them all. The claude-quickstarts OpenShell design for Claude Managed Agents accepts that only the ceiling bounds it, though human review of the policy diff comes before anything spreads to other sessions. The `grow` reviewer does not hold such an agent, and the "used it" test in `promote` does not either, since usage is the agent's own choice. This exposure belongs to the Discover phase of openshell-policy.